Half of a real-estate listing writer's traffic has moved to Claude Opus 5.6, and the other half still uses Claude Opus 5.5. The developer looks for a row labeled "Claude Opus 5.6" among the organization's limits, planning a separate budget for it. Labels are the wrong thing to search. In Claude Platform's Rate Limits API, an entry can cover models that its `group.display_name` never mentions, and that label is for display only and might change. The `models` list shows which models share the limits. One example entry, trimmed, reads:

```json
{
  "group": {
    "type": "model_group",
    "id": "rlg_01Hq7YkP3mZ9dTwRx4cVbN2s",
    "display_name": "Claude Opus 5.5"
  },
  "models": ["claude-opus-5-5", "claude-opus-5-6"]
}
```

Given that response, `claude-opus-5-5` and `claude-opus-5-6` draw on one set of limits, so the listing writer budgets both halves of its traffic together.